A property-management startup has an agent write a weekly occupancy report on a timer. The run begins with a one-line chat message, and each Monday someone reads the report against a personal checklist to see whether every building is covered.

That checklist points to a better start. In Claude Managed Agents, a scheduled deployment (beta header `managed-agents-2026-04-01`) fires sessions on a cron schedule, and its `initial_events` can begin with either `user.message` or `user.define_outcome`. When a run's job is one deliverable, such as a weekly report, a compliance scan's findings file or a dataset, it should start with `user.define_outcome` plus a drafted starter rubric. This is the same default that applies to sessions. The report gives the grader an artifact to score, and the checklist is natural material for the rubric.

A `user.message` start fits runs that are conversational or that have no checkable output.